**`POST /v1/messages/batches/{message_batch_id}/cancel`**

Cancel a Message Batch is the Claude API beta endpoint for canceling a batch of Message creation requests. A batch may be canceled any time before processing ends. Once cancellation is initiated, the batch enters a `canceling` state. In that state the system may complete any in-progress, non-interruptible requests before it finalizes the cancellation.

```
POST /v1/messages/batches/{message_batch_id}/cancel
```